**Our WIF rule already names a single repository, but I only want code on main to be able to call Claude. Feature branches and PRs should be shut out. Possible?**

Yes, constrain the `ref` claim. A Workload Identity Federation (WIF) rule can check claims in the GitHub Actions identity token beyond `sub`, and `ref` is one of them. Add it under `claims` in the rule's `match` block:

```json
"match": {
  "subject_prefix": "repo:your-org/your-repo:*",
  "audience": "https://api.anthropic.com",
  "claims": {
    "ref": "refs/heads/main"
  }
}
```

That ties the rule to your protected branch, so neither pull-request runs nor feature-branch runs match it. If you ship from a release branch, put that branch's ref in place of `refs/heads/main`.